OAuth 2.0 and PKCE are the two security mechanisms named for a Claude plugin that handles nCino Mortgage users and org structure. They appear in a marketplace sentence that also covers permissions and auditing: "Secured with OAuth 2.0 and PKCE, permission-aware, and fully audited." The sentence comes from the claude.com listing for nCino Mortgage Admin MCP and is that listing's own description of the plugin.